**My agent is midway through editing records it shouldn't touch. Google Cloud access is already gone and it keeps working. What actually makes it stop, and does stopping roll anything back?**

On Claude Models on Google Cloud (Anthropic managed), a running Claude Managed Agents (beta) session continues after Google Cloud access is revoked. Send a `user.interrupt` event by itself. The model response stops immediately, though a tool call that is already running can complete first, so one more edit may land.

Nothing is rolled back: an interrupt does not undo what the agent already did or sent. It also ends no workflow run. The session goes `idle` unless a workflow run keeps it `running`, in which case send a `user.message` asking the agent to stop the open runs.